A fintech startup's provisioning job updates the repositories, plugins and credentials that Claude uses in Slack. One run gets a `503`, and the developer plans to look at the change log to decide what went through.

The Activity Feed is unreliable for that decision. When a Claude Tag API request (beta, Claude Enterprise only) to change a Claude Tag Bundle returns `503`, the feed might not match what was stored. The mismatch depends on the part being changed:

* A repository request can record an event whose list of repository changes is empty.
* A plugin request might record no event.
* A credential or domain entry request can record events even if nothing was stored.

The check is to read the Bundle itself: its repository lists, plugin list, credential list, or domain entries. After a `503` on a credential request, for example, the job reads the credential list.